Users who authenticate to Claude Code through the console with an API key gained support for the `--channels` flag in release 2.1.128. For a console organization with managed settings, the release alone is not enough, because the feature has to be switched on first. The required setting for those organizations is `channelsEnabled: true`.